**One spend cap, several SDK spellings**

A developer porting Claude Managed Agents (beta) code between languages meets the session's spend cap under different names. Go and C# call it `MaxListCost`, inside a field named `Budget`; Java and PHP call it `maxListCost`; Python uses `max_list_cost`. In every case the cap pairs an amount in cents with an uppercase ISO-4217 currency code, and that code can only be `USD`. Beside the cap sits a type marker that never varies from `"limit"`. These two fields together form the session's `budget` object, shown here in Python for 50 cents:

```python
{"type": "limit", "max_list_cost": {"amount": "50", "currency": "USD"}}
```